**Q: I looked for memory versions under `Memories` in the Go SDK and found nothing. Where are they?**

They sit beside `Memories`, not under it. The Anthropic Go SDK exposes them through the beta sub-service `client.Beta.MemoryStores.MemoryVersions`, which has three methods: `Get`, `List` and `Redact`.

```go
var listParams anthropic.BetaMemoryStoreMemoryVersionListParams
page, err := client.Beta.MemoryStores.MemoryVersions.List(ctx, memoryStoreID, listParams)

var getParams anthropic.BetaMemoryStoreMemoryVersionGetParams // fill in
version, err := client.Beta.MemoryStores.MemoryVersions.Get(ctx, memoryVersionID, getParams)
```

`List` takes the store's ID, calls GET /v1/memory_stores/{memory_store_id}/memory_versions and returns `*pagination.PageCursor[anthropic.BetaManagedAgentsMemoryVersion]`. `Get` takes a version's ID and calls GET /v1/memory_stores/{memory_store_id}/memory_versions/{memory_version_id}.